**Giving Claude a legal analyst persona in Python**

*First week with the Claude API. I want Claude to act as a real estate law specialist for sublease summaries. Do I send that as an extra message?*

Anthropic's legal summarization example sets the role with the `system` parameter of `client.messages.create()` and sends just one message:

```python
import anthropic

client = anthropic.Anthropic()

response = client.messages.create(
    model="claude-opus-5-6",
    max_tokens=16000,
    system="You are a legal analyst specializing in real estate law, known for highly accurate and detailed summaries of sublease agreements.",
    messages=[
        {"role": "user", "content": prompt},
    ],
)
```

The `system` string holds only the role. The `prompt` variable carries everything else: your summarization instructions and the agreement text, together in that single `user` message. The call shown uses Claude Opus 5.6 through the Python SDK.